The treasurer of a conservation charity keeps hearing that artificial intelligence is changing how people give, and he wants numbers from his own organization before he believes it. He has two separate questions: how much the AI features in the charity's Fundraise Up service add, and whether any gifts arrive by way of AI assistants. Fundraise Up for Organizations, a plugin listed in the Claude marketplace, addresses both, by Fundraise Up's account. Its listing says users can "measure the contribution of Fundraise Up's AI features, and follow donations made or referred by AI assistants." The second phrase covers two cases, a donation that an assistant made and one that an assistant referred. Since the plugin connects an AI assistant to the charity's fundraising data, the treasurer can raise both questions in a chat with Claude.